**Q: Our Claude Team plan is invoiced in euros. Can we move up to Enterprise and keep paying in euros?**

No. Claude Enterprise plans are billed in US dollars (USD), and that holds for both kinds of Enterprise plan, self-serve and sales-assisted. Picking one type over the other won't change the billing currency. Your euro billing also affects how you upgrade: an organization whose Team plan is billed in any currency other than USD has to contact Anthropic's Sales team to move to Enterprise. Reach out to Sales to start the upgrade, and let your finance team know that Enterprise charges will arrive in USD.